**Handoff checklist for the Owner**

*I run the tunnel stack, but I'm not an Owner in our Claude Enterprise org. What do I send the person who is? Can we start rough and tune it afterward?*

For a tunneled MCP connector with Tunnel OAuth configuration, send the connector URL, the authentication settings to choose, the OAuth client ID if you have one, and the field values (issuer, endpoints and scopes). The connector URL is the MCP server's tunnel hostname followed by its path, for example `https://docs.abc123.tunnel.anthropic.com/mcp`.

Tuning afterward isn't possible, because the values lock when the Owner adds the connector. A correction requires removing the connector and adding it again, and every member has to reconnect after a removal. Check each value carefully before you hand it over.